A developer who wants to look for vulnerabilities in only their own changes before committing has that option in Claude Code, and so does one who wants an entire codebase checked. Any repository that the developer can clone will work, by Anthropic's account from Jul 22, 2026. Both kinds of check come from the Claude Security plugin, announced in beta on that date.